# Checklist: granting Claude Science the smallest permission that works

Use this list when sandboxed Claude Science code on a connected machine is blocked from a website or a folder. The sandbox limits both, and you can open it narrowly or broadly.

**Code needs a website**

- [ ] Name the site and ask Claude to allow it.
- [ ] If the machine's admin restricts sites, or Claude Science goes through your organization's proxy, ask for permitted sites individually.
- [ ] Remember that Claude can allow sites with no confirmation from you in **Auto** mode, or once you've picked **Always allow** for a previous site.
- [ ] Ask Claude to "allow any website" only when you accept the cost. The request opens HTTPS sites for that chat without listing them. In exchange, any file the code can read can be sent to any site, and code can reach some internal sites of your organization.

**Code needs to change or save files** (Linux machines connected with remote control)

- [ ] Look up when you connected the machine. For a connection made on or before December 17, 2026, start by running the **Add compute** command on the machine again and answering yes to its questions.
- [ ] Ask Claude to change or save files in the folder, and tell it to ask for only that folder. Once you allow it, the access applies to that chat and lasts until the chat's end.
- [ ] Keep in mind that changes and deletions have no undo, and that code can leave a file that later runs as you, outside the sandbox.
- [ ] Read the extra explanation for riskier folders. For one that holds programs, for example, Claude describes the risk and asks a second time.